**Remote settings outrank everything, so I should set `forceLoginOrgUUID` in the claude.ai admin console, right?**

Login keys are an exception to that ranking. On a machine that has an MDM policy or a managed settings file, Claude Code takes login keys from that policy or file, even when remote settings set the same key. Anything configured in the claude.ai admin console counts as remote settings, so put `forceLoginOrgUUID` and the other login keys in the MDM policy or the file. If a machine has both, use the MDM policy.

One version caveat applies: until every client runs Claude Code v2.1.299 or later, also set `forceLoginOrgUUID` and `forceLoginMethod` (as `"claudeai"` or `"console"`) in server-managed settings from claude.ai.